**We run Claude Platform on AWS. Do I list workspaces by hitting api.anthropic.com with a bearer key like everyone else?**

The AWS call differs in both host and authentication. On Claude Platform on AWS, List Workspaces (beta organization API) goes to a regional `aws-external-anthropic` host and is signed with AWS SigV4 using your AWS credentials:

```bash
curl https://aws-external-anthropic.$AWS_REGION.api.aws/v1/organizations/workspaces \
    -H 'anthropic-version: 2026-10-21' \
    --aws-sigv4 "aws:amz:$AWS_REGION:aws-external-anthropic" \
    --user "$AWS_ACCESS_KEY_ID:$AWS_SECRET_ACCESS_KEY" \
    -H "x-amz-security-token: $AWS_SESSION_TOKEN" \
    -H "anthropic-workspace-id: $ANTHROPIC_AWS_WORKSPACE_ID"
```

The access key ID and secret go in `--user`, the session token travels in `x-amz-security-token`, and the request also carries an `anthropic-workspace-id` header. The path `/v1/organizations/workspaces` stays the same.